An outbound TCP 443 rule written with IP ranges can let an MCP tunnel stack in Claude Enterprise reach Anthropic on a network that filters by address. Choosing the ranges is the step to read carefully. Although the traffic leaves your network, the correct entries on Anthropic's IP addresses page are those listed as inbound. This guidance concerns the connections to Anthropic specifically.